Mei manages the support tooling at a software company and wants everything Claude sends from `#support-ops` to the helpdesk host to use the team's own key. She added that key to the channel, limited to a few paths, but left an older key for the same host on the workspace.

In Claude Tag, that older key can still act in the channel. Credentials apply at three scopes: a channel, its workspace, and **Slack**, which covers every connected workspace and channel. The narrowest credential wins only for the requests it covers. When the channel's credential is limited to certain paths or HTTP methods, other requests to the host use the next credential that covers them from a wider scope.

To keep the channel on one credential for that host, Mei attaches credentials for the host only at the channel's own scope, with none on the workspace or **Slack**.